**Questions to bring to your identity team before connecting a token-based model gateway**

Connecting a self-hosted Claude Managed Agents server to a model gateway that has no long-lived key requires answers from whoever runs your identity systems. The questions differ by credential supplier (`inference.credentials.supplier`).

*For `oauth_exchange`, where the server trades a signed assertion from your callback at an OAuth token endpoint:*

1. **Which parameters does the token endpoint require?** Out of the box the server sends only `grant_type` and the assertion. Extra requirements can go under `exchange` as `client_id`, `scope`, `params`, or `auth`.
2. **Can those four fields express everything it needs?** If they can't, drop `exchange`. Your callback then fetches the access token on its own and puts it in the `assertion` field, and the server passes that to the gateway.
3. **Does the reply include `expires_in`, or does the token have an `exp` claim?** When both are absent, the token is used but never stored, so the server requests another for each model call.

*For `azure`, where the gateway checks Microsoft Entra ID tokens:*

4. **What is the application ID URI or application ID of the gateway's registration?** That value plus `/.default` becomes the scope:

   ```yaml
   azure: { scope: "api://11111111-2222-3333-4444-555555555555/.default" }
   ```

   Use only the gateway's own registration. A token for a different resource lets the gateway's operator act as the server at that resource.
5. **Does the registration require an app role?** Have it assigned before the server starts to the server's Azure identity, which is set up as for Entra ID under Microsoft Foundry. A late assignment waits for the server's next token. Then run a turn through the gateway under that same identity before relying on it.